**Smartsheet and Claude: milestones of a 2026 rollout**

Smartsheet's work management platform serves more than 120,000 organizations, among them over 85% of the Fortune 500. The milestones below follow its deployment of Claude as reported in the Smartsheet case study on claude.com.

- **Early 2026.** Smartsheet put Claude to work in three places. Customers got a conversational AI layer, engineers got Claude Code, and all employees got Claude Enterprise.
- **Fiscal year kickoff day.** Claude Enterprise launched company-wide on the same day as the kickoff, and 272 employees completed training on Day 1.
- **Within 2.5 weeks of the Claude Enterprise launch.** Active use reached 49% of the employee base.
- **Within days of the connector's early access launch.** The Smartsheet MCP Connector for Claude lets people view, create and manage Smartsheet work from a Claude conversation. Smartsheet's corporate social responsibility team used it to evaluate 3,200+ nonprofit applications in under an hour, which nobody had planned for.
- **March 2026.** The connector launched. It supports 36+ operations.
- **First 30 days of the connector.** It recorded 1.76 million tool calls, and 1,400+ organizations used it during that time.

At the time of the case study, three efforts were still in progress. Smartsheet was expanding its MCP (Model Context Protocol) server toward parity with what users can do inside the product. It was growing its internal connector ecosystem from five to more than 20, and its engineers were deepening agent-first workflows across 52 teams. Ravi Soin, Smartsheet's Chief Information & Security Officer, stated the goal this way: "The endgame is simple: every corporate system, reachable through Claude. MCP is how we get there."